A technical writer has reworded the instructions for her team's issue-tracker assistant, yet it still answers the way it did before. The assistant is the Linear × Claude Managed Agents bridge from anthropics/claude-quickstarts, and its setup guide gives two causes for an old prompt or model.

The first shows in the line printed at startup:

```
Using agent ... (from ...)
```

`from CLAUDE_AGENT_ID` means that there is no entry in `claude-lock.json`, the lockfile of agent and environment IDs, so an ID from `.env` is in use. An older setup of the bridge wrote IDs there. She runs `ant apply agents environments` in the bridge's directory, or deletes the stale lines.

The second cause is a `.env.local` left from the cookbook version of the bridge. Bun, the runtime that the bridge needs, loads `.env.local` over `.env`, so she deletes it.